Staff at a public health agency have been told that Claude is coming, and a few eager epidemiologists ask their IT administrator, Lena, why they cannot log in yet. She has not finished the first setup. In Claude for Government, members cannot sign in until the tenant, meaning the agency's deployment, has two things: an email domain that has been verified, and a connection to the agency's identity provider.

Lena handles both in the setup wizard. As a tenant administrator, she goes to the tenant view of the web portal and selects **Resume setup**. The **Domains** step covers claiming and verifying the email domain, and the **Single sign-on** step that follows connects the identity provider. New people also need a routing rule that places them in an organization, which is the wizard's **Routing** step.